# Worked example: reusing an existing Azure Key Vault key for Claude CMEK

A team wants to use a key it already has as its customer-managed encryption key (CMEK) for Claude Platform. The key is `claude-wrap`, a 3072-bit software-protected RSA key in the vault `contoso-kv`, and its current version carries the tag `team=platform`.

The key type comes first. An existing key must be a supported type: 256-bit AES (`oct-HSM`), or RSA of 3072 bits or larger (`RSA-HSM` or `RSA`). This key qualifies.

What it lacks is the organization tag, `anthropic-org-<ORGANIZATION_UUID>=true`, where the placeholder is the Anthropic organization ID in lowercase. Verification in Claude fails for a key without that tag. The team adds it in the Azure CLI or Cloud Shell:

```bash
az keyvault key set-attributes \
  --vault-name contoso-kv \
  --name claude-wrap \
  --ops wrapKey unwrapKey \
  --tags anthropic-org-<ORGANIZATION_UUID>=true team=platform
```

Two effects of this command deserve attention. `--ops wrapKey unwrapKey` limits the key to those two operations. `--tags` overwrites the tags on the current key version, which is why `team=platform` is repeated as a `name=value` pair. Leaving it off would drop that tag.

The command stands in only for key creation. The team still has to create Anthropic's service principal and assign it the **Key Vault Crypto Service Encryption User** role on the key.

With that done, an Organization Admin adds the key in the Claude Console and clicks **Verify** beside it in the **Encryption keys** list. **Connected** confirms a passing check, and **Connection failed** reports a failing one.